WisdomAI's Claude marketplace listing pairs its uses with example prompts. For asking questions of governed business data, it offers "How did Q3 net revenue track against plan in EMEA?" For tracing an answer to its definitions and sources, the example is "Which definition of net revenue was used, and what data did it come from?" For seeing what is available to the user, it gives "What data do I have access to, and which metrics are defined for finance?"